The team behind a recipe-planning chatbot monitors its Amazon S3 bucket with a mail filter that pages someone when Anthropic sends a failure notice, plus an occasional glance at the status in the Claude Console.

For customer-owned storage under Enterprise Frontier Safeguards (EFS, a Claude Platform beta), neither signal is enough. The status can stay unchanged after an inconclusive daily check even though the bucket has stopped working, and waiting for an email is not the way to detect failure. The better test is to watch for new objects under `slab/` or `safeguards-data/slab/` while the chatbot is sending requests.

An empty prefix has a second possible cause. If the storage destination was selected for the workspace within the last few hours and nothing has arrived, the change might not have taken effect.